A bookkeeper for a catering company has a month-end cleanup list: remove a duplicate entry, send a quote to a customer, and file a scanned receipt with the record it supports. None of these is simply entering a new transaction.

NumbersGame MCP, which connects QuickBooks Online and Xero to Claude and is listed in the Claude marketplace, covers such tasks in addition to creating and updating records. According to its listing, it can apply credits, convert a purchase order to a bill, and void or delete what shouldn't be there. It can also email invoices, estimates and purchase orders to the customer, and attach supporting documents to any record. Working down her list, the bookkeeper asks Claude to void or delete the duplicate, email the estimate to the customer, and attach the receipt to the matching record.